Salesforce in Claude, a plugin built with Salesforce and announced in beta on September 15, 2026, is set up by an organization's admins. They connect Salesforce once for the organization, and they choose which groups get the plugin. For the sellers who receive it, the plugin brings accounts, opportunities, and pipeline into Claude under their existing Salesforce permissions.